MakeBox for Pinterest is a plugin listed in the Claude marketplace. It lets a user create, publish and schedule Pinterest Pins from Claude. The plugin handles three kinds of Pin: image, carousel and video. Pins come with SEO (search engine optimization) titles, descriptions and alt text. On the question of who has the final say, its listing tells the user, "You approve every Pin."